Staggered fan-out is the cache-friendly way to send N Claude API requests over one shared prefix. It has three steps. Send 1 request, which writes the prefix to the prompt cache at its `cache_control` breakpoint. Wait for that request's first streamed token, not for the whole response. Then fire the remaining N-1 requests, which read the entry just written. The first token is the signal because a cache entry becomes readable when its response begins streaming.